**Planning a migration from Claude Sonnet 4.6 to Claude Sonnet 5. I assume changing the model string is all it takes?**

Not quite. The June 30, 2026 launch of Claude Sonnet 5 (`claude-sonnet-5`) came with three behavior changes to check first.

1. Adaptive thinking became on by default.
2. Manual extended thinking, where you set a token budget for thinking yourself, was removed. It had already been deprecated on Claude Sonnet 4.6, and on Claude Sonnet 5 this setting returned a 400 error:

```
thinking: {type: "enabled", budget_tokens: N}
```

3. Sampling parameters set to non-default values were rejected. Giving `temperature`, `top_p` or `top_k` anything other than its default returned a 400 error.

Search your request-building code for `budget_tokens` and those three sampling parameters before you switch.